**Best way to give Claude Code to a whole company? No special infrastructure needs.**

Choose Claude for Teams or Claude for Enterprise, the recommended deployment of Claude Code for most organizations. One subscription gives each team member both Claude Code and Claude on the web, billing is centralized, and there is no infrastructure to set up.

The alternatives are worth comparing when an organization has specific infrastructure requirements. Amazon Bedrock suits AWS-native deployments, Claude Platform on AWS suits AWS Marketplace billing with Claude API features, Google Cloud's Agent Platform suits GCP-native deployments, and Microsoft Foundry suits Azure-native ones. The Anthropic Console is aimed at individual developers. Since you have no such requirements, Teams or Enterprise is the fit.